**`BetaToolRunner.runUntilDone()` and direct await**

`runUntilDone()` waits for a tool runner's conversation and returns the final assistant message. It belongs to `BetaToolRunner`, which the beta `toolRunner()` method of the Anthropic TypeScript SDK returns. Unlike `done()`, it eagerly reads the stream. The runner object is also directly awaitable, and awaiting it is equivalent to calling `runUntilDone()`, so either line below gives the final message.

```ts
const finalMessage = await runner.runUntilDone();
```

```ts
const finalMessage = await runner;
```